**The format is the same, so I can paste our whole `managed-settings.json` into the Claude Code page of the Enterprise Admin Console and everything carries over, right?**

Not everything. Unlike the file, the JSON on that page takes only a fixed list of settings, and Claude Code ignores the rest. A warning under the editor names the ignored settings. Apart from `hooks` and `statusLine`, no setting in the JSON can run a command or grant a permission. Allow rules and the default permission mode don't apply. No setting there can sign in, choose a provider, or choose a model. Be careful with `hooks` and `statusLine`: both run commands on the developer's computer, and Claude Code doesn't ask the developer first.